**I've written reference summaries before, and I'm curious whether the claude-cookbooks summarization eval has a metric that grades summaries against references like those. Which script does that?**

The script you want is `rouge_eval.py`. It implements the ROUGE score, short for Recall-Oriented Understudy for Gisting Evaluation, which assesses the quality of summarization by comparing it to reference summaries. Within the summarization evaluation of Anthropic's claude-cookbooks repository, `rouge_eval.py` is one of three custom evaluations run through Promptfoo, the other two being `bleu_eval.py` and `llm_eval.py`. Before running it, install the additional dependencies for the custom evaluations with `pip install nltk rouge-score`.